To see how a registered OpenTelemetry destination answers a delivery from the Claude API, a caller can have a single span sent to it. That span is named `anthropic.test` and carries the destination's registered headers. There is one attempt and no retry, after which the destination's answer is reported back. The beta operation is "Test a Telemetry Destination":

```
POST /v1/organizations/telemetry_destinations/{destination_id}/test
```